**A conversation before a reseller's launch of Claude user profiles**

Two engineers run a gateway that sells Claude API access to companies. They are preparing user profiles, the records that let Anthropic apply a restriction or ban to one customer instead of their whole organization.

**Ines:** My Python backfill script creates one profile per company with this call:

```python
client = anthropic.Anthropic()

profile = client.user_profiles.create(
    access_type="passthrough",
    external_user_details={"reference_id": "cust-8f2a1c", "country": "US"},
)
print(profile.id)
```

**Tomas:** Is `passthrough` needed?

**Ines:** For us, yes, because these companies buy API access. If they only used our product, we'd leave `access_type` out and get an `application` profile.

**Tomas:** Should new accounts start with `enforcement_status` set to `"unrestricted"`?

**Ines:** We don't send it. Anthropic sets that field and `enforcement_actions` to show restrictions or bans it has open on a profile. It also sets `programs`, the customer's status in programs such as the Cyber Verification Program, which attribution doesn't use.

**Tomas:** Then let's run the whole customer list tonight.

**Ines:** First I'm contacting our Anthropic account team. We may hold any number of profiles, but creation is rate limited. Exceeding the limit returns a `429` with a `retry-after` header, and the account team can raise it for a bulk registration.

**Tomas:** What happens to a company we haven't reached yet?

**Ines:** Its requests carry no ID, so they aren't attributed to any end customer. We shouldn't make up a value, since a malformed or unrecognized ID gets a `400`.

**Tomas:** And conversations already under way when we start sending IDs?

**Ines:** Switching to or from a `passthrough` ID mid-conversation can drop earlier thinking blocks. We should expect that at launch and send the ID anyway.